A cache breakpoint in Claude's prompt caching marks where the cached prefix ends, and an explicit one is set by placing `cache_control` on a content block. Its correct position is the last block that stays identical across requests. When a prompt has a static prefix followed by a varying suffix, such as timestamps, per-request context, or the incoming message, the breakpoint goes at the end of the prefix and not on the varying block.